A mobile team lead named Kofi has been asked to report how many colleagues used Claude Code this month. His company is on Claude for Teams, and he cannot work out where such numbers live or whether he is allowed to see them.

The numbers are in the Claude Code analytics dashboard. For both Claude for Teams and Claude for Enterprise, its address is claude.ai/analytics/claude-code. Viewing is tied to role: Admins and Owners of the Claude organization can see the dashboard. If Kofi holds one of those two roles, he navigates to that address and reads usage metrics such as daily active users and sessions. If he holds neither, he asks an Admin or Owner to look up the figures. The address platform.claude.com/claude-code is a different dashboard, meant for API customers on the Claude Console.